**Questions and answers: what redesigned Claude projects are used for**

*What kind of job suits a project?*
Anthropic says that a redesigned Claude project, announced in beta on Team and Enterprise plans on November 30, 2026, fits any job that would otherwise be split across several chats. Claude divides the work into threads, separate lines of work inside the project.

*Are there examples outside of coding?*
Anthropic gives two. For launch preparation, Claude uses separate threads to build the launch page, write the support FAQ and draft the announcement email. For support analysis, a member uploads a ticket export and requests the 10 most common integration mistakes, and Claude's write-up goes in the project so that later threads can build on it.

*What do the coding examples look like?*
One is a change to every repository at once: asked to bring all services up to a new lint config, Claude runs a thread per repository, and each thread has its own pull request. The other is a migration. When asked to move an app off a deprecated library, Claude splits the work into threads that follow the project's instructions, and new bugs go into the same conversation.

*Can an existing project be converted for this kind of work?*
Sometimes. Existing projects are called classic projects, and upgrading one is optional. The member who created it is the only person who can upgrade it. Shared projects and some others can't be upgraded, and organizations with custom data retention can't upgrade at launch.